Monthly energy reports at a solar installer depend on Python scripts, but the sandboxes where its agent works don't include Python. The company uses Claude Managed Agents (beta) with the `cma-sandboxes` Helm chart, which starts one Kubernetes pod per session, and agents there can't install packages mid-session.

The fix is to supply custom images:

1. Build both images, the dispatcher (which claims work and starts pods) and the sandbox, from the `anthropics/anthropic-cli` repository at the release's tag. The Install section of the chart's install guide on GitHub lists the commands.
2. Push them to your own registry under the names `cma-dispatcher` and `cma-sandbox`. Tag each with the chart's version, so a chart installed with `--version 0.1.2` needs the tag `0.1.2`.
3. Set `image.registry` to that registry.

Teams that pin image digests have one more change to make: the pinned digests must be those of their own images.